**Checklist: before you redact a memory snapshot in Claude Managed Agents**

Suppose an agent wrote a paragraph of wrong setup instructions into a memory, a later edit fixed it, and the team no longer wants the bad text in the history. A memory is a text document inside a Managed Agents memory store, and each change to it leaves a snapshot called a memory version. Memory store endpoints are in beta and take `anthropic-beta: agent-memory-2026-07-22`. Adding `managed-agents-2026-04-01` to the same request returns a 400.

1. **Locate the snapshot.** Call ListMemoryVersions with the `memory_id` filter so that the results cover that one memory. The latest version is at the top, so the fix appears above the mistake that it replaced.

```
GET /v1/memory_stores/{memory_store_id}/memory_versions?memory_id={memory_id}
```

2. **Note anything you still need.** Redaction clears four fields: `content`, `content_sha256`, `content_size_bytes` and `path`. Afterwards the version shows no text, hash, size or path. If your own records refer to the snapshot by its path or hash, save the version ID beside them first.

3. **Confirm that what remains is enough.** The actor and the timestamps are preserved, so the trail still says who made the change and when.

4. **Send the request.** RedactMemoryVersion is a `POST` to the version's own path with `/redact` appended.

```
POST /v1/memory_stores/{memory_store_id}/memory_versions/{version_id}/redact
```

Archiving the store beforehand does not block the last step. An archived store can't be written to or attached to new sessions, but API reads, deletes and redaction still work on it.